**I thought only system prompt changes could break a Claude Fable 5.2 conversation. Tool definitions and old messages are fair game, aren't they?**

They aren't. Claude Fable 5.2 uses preserved thinking, meaning earlier thinking blocks stay in the history, and three kinds of edits between requests affect them: a change to the system prompt, a change to the tools, and a change to an earlier message. Each one invalidates the thinking blocks that come after the point in the history where the change was made. Rewording a message in turn 3, for example, invalidates the thinking blocks that follow turn 3.

By default, the Messages API rejects a request in that state. The Message Batches API drops the invalid blocks by default instead.